**Getting NetSuite subsidiaries, accounting books, accounting contexts and nexus IDs**

Subsidiaries, accounting books, accounting contexts and nexus IDs each have a tool of their own in the Claude marketplace's NetSuite listing at claude.com/marketplace/plugins/oracle-netsuite. Taken in that order, the four tool names are:

```
ns_getSubsidiaries
ns_getAccountingBooks
ns_getAccountingContexts
ns_getNexusIds
```

These sit alongside the listing's record, report, saved search, SuiteQL and app tools.